Identity tokens need no switch turned on in Google Cloud: once a workload has a service account attached, Google issues them automatically. A team preparing Cloud Run, Cloud Functions, App Engine, or Compute Engine for Claude API Workload Identity Federation (WIF), the exchange of a Google token for Claude API access, therefore only attaches a dedicated account to the service or instance. On Cloud Run that is done at deploy time with `--service-account`:

```bash
gcloud run deploy my-service \
  --service-account inference-worker@my-project.iam.gserviceaccount.com
```